The email address on a Claude account is fixed. At this time, it is not possible to change the address associated with the account once the account exists. For that reason, anyone creating a Claude account should choose an email address that they will have long-term access to. A person who later needs to use Claude with a different address has to move to a new account rather than edit the old one.